**Q: I add workspaces to a federation rule in Go by passing the rule ID as the string argument. Removing one works the same way, right?**

No, the string argument of `Remove` is the workspace ID. In the Anthropic Go SDK, the beta method `client.Beta.Organization.Federation.Rules.Workspaces.Remove` takes a context, a `workspaceID` and an `anthropic.BetaOrganizationFederationRuleWorkspaceRemoveParams`. `List` and `Add` on the same service take the federation rule ID in that position. Both IDs are plain strings, so the compiler will not catch a mix-up.

`Remove` sends DELETE /v1/organizations/federation_rules/{federation_rule_id}/workspaces/{workspace_id} and returns `*anthropic.BetaOrganizationFederationRuleWorkspaceRemoveResponse` with an error.

```go
// params: anthropic.BetaOrganizationFederationRuleWorkspaceRemoveParams
resp, err := client.Beta.Organization.Federation.Rules.Workspaces.Remove(ctx, workspaceID, params)
```